**Deciding when a reminder is due**

Knowing how to ask a Claude agent for a progress report is half of the problem, and the other half is timing. Anthropic's approach in its Claude Platform thinking examples ties the timing to the agent's own steps: the application tallies each step where the agent called a tool but stayed silent. That tally prompts the request for an update, which goes out as a turn-scoped system message. The example that works this way is titled "Reminding a quiet agent to send progress updates."